**Each tool works alone, but together they're rejected. Why?**

*Chatty version: I tested about thirty strict tools one by one on the Claude API and every one was fine. Put them in a single request and it fails on complexity. Thirty is nowhere near 256!*

The 256 figure is just the explicit limit on tools with `strict: true` per request. Structured outputs also have internal limits on the size of the compiled schemas, and a request can break those while meeting the explicit one. Optional parameters, union types, nested objects and the number of tools interact, so the compiled result can grow disproportionately large. Going over the internal limits returns a 400 error reading `Schema is too complex for compilation.`, and the remedy is reducing your schemas' complexity. Some limits differ on Claude 5.5 and earlier models.